When pursuing new business, the Norwegian group TRY has help with writing proposals, optimizing RFP (request for proposal) responses, shaping competitive differentiation strategy, and justifying and presenting budgets. Its project managers and client service teams get meeting summaries, tracked action items, insights drawn from complex client documents, technical information turned into clear client messages, and automated routine communications. The tool behind both sets of tasks is Claude Enterprise, as Anthropic's TRY case study reports.